A developer who adds the bash tool or the text editor tool to a Claude API request also has to write the code that responds to it. Each `tool_use` block for those two tools is handled locally by the application, and the term for such tools is client-executed. The web search and code execution tools differ: they run on the server side and are called server-executed. All four are Anthropic-defined tools.